Brex and Rakuten are the two organizations named in chapter 7 of Anthropic's guide "Scaling agentic coding across your organization," a chapter titled "Beyond the obvious: innovative agentic coding applications." Anthropic said there that organizations like these were discovering that Claude Code's capabilities extend far beyond basic code generation into transformative business processes. The guide reflects insights as of August 2025, and it cautions that best practices continue to emerge because agentic coding is evolving rapidly.